**Same core APIs whether Anthropic or the customer hosts**

Developers who have built agents on Anthropic's hosted Managed Agents service keep working with the core APIs they know when their company moves the service into its own cloud or on-premise. Anthropic stated this in November 2026, when it introduced the private beta in which the customer operates the server, database and workers: self-hosted Claude Managed Agents.